**I'm reading through what the RailCore connector exposes to Claude. I believe PNR checking and PNR tracking are separate tools rather than one. Have I got that right, and what covers seats and fares?**

You have it right. RailCore, the Indian Railways connector for Claude, lists `check_pnr_status` as well as `track_pnr` and `stop_tracking_pnr`. For seats it lists `check_seat_availability` and `find_confirmed_seats`, and for fares `get_fare`. One limit applies to the seat side: seat checks pause during IRCTC's nightly maintenance, about 11:45 PM to 12:20 AM IST. None of these tools books, cancels or pays for a ticket, since RailCore cannot do that.